Four people in one engineering department heard that Claude Code can publish its work as a web page, and each asked whether it suited their job. A reviewer wanted help following a large code change. A new hire wanted to understand how the services fit together. A product manager wanted numbers in one view, and a release manager wanted to track what remained before shipping.

Anthropic's own examples of a Claude Code artifact match all four: pull request walkthroughs, system explainers, dashboards and release checklists. An artifact is a live, interactive web page built from the full context of a session, and it updates as the session works. The announcement of June 18, 2026 illustrated the dashboard case with a Claude Code terminal publishing a returns dashboard as an artifact with a claude.ai link. The feature was in beta for Team and Enterprise organizations.